HTTP 429 and 529 errors have an extra cause with structured outputs on Claude Sonnet 5.6: the API can return either one when it compiles a JSON output schema. Retry both. A different failure needs catching in two SDKs, Python and TypeScript, where `client.messages.parse()` can raise a JSON error. Add handling for each case to the code that reads responses when you migrate to this model.